**Questions and answers: exact rules in the claude-cookbooks research-agent hosting example**

The hosting example in Anthropic's claude-cookbooks repository packages a Claude Agent SDK research agent as a container. A few of its rules depend on precise names and patterns.

*Why is the image not built from inside `hosting/`?*
Besides `hosting/`, the image needs the `research_agent/` and `utils/` directories. The Docker build context is therefore their parent, `claude_agent_sdk/`, and the `-f` flag points to the Dockerfile:

```bash
cd claude_agent_sdk/
docker build -f hosting/Dockerfile -t research-agent .
```

*What is unusual about the ignore file?*
Its name carries a prefix. The file is `Dockerfile.dockerignore`, it sits next to the Dockerfile, and using it requires the BuildKit builder.

*Does BuildKit need to be turned on?*
That depends on the engine. BuildKit is already the default builder in Docker Desktop and in Docker 23.0+. An older engine needs the build to be run with `DOCKER_BUILDKIT=1`.

*Which session identifiers does the server accept?*
The `session_id` in `POST /sessions/{session_id}/messages` has to match this regular expression:

```
^[A-Za-z0-9][A-Za-z0-9_-]{0,63}$
```

A letter or digit comes first. Up to 63 more characters may follow, drawn from letters, digits, underscores and hyphens, which caps the length at 64 characters.

*What happens when the identifier breaks that pattern?*
The server responds with a 400. An identifier that starts with a hyphen or contains a dot would fall in this category.